**Where does the text "expects YYYY-MM-DD" belong on a tool?**

*I'm new to tool use. My tool class has a date field with a specific format, plus a rule about when the tool should be called at all. How do I get both into the definition with the Anthropic Java SDK?*

Each piece has its own annotation, and both add a description to the tool's JSON schema. The when-and-how guidance goes in `@JsonClassDescription` on the tool class. The detail about one parameter goes in `@JsonPropertyDescription` on that parameter.

```java
import com.fasterxml.jackson.annotation.JsonClassDescription;
import com.fasterxml.jackson.annotation.JsonPropertyDescription;

@JsonClassDescription("List meetings for a day. Use when the user asks about their schedule.")
static class ListMeetings {

    @JsonPropertyDescription("The day to look up, as YYYY-MM-DD")
    public String date;
}
```

Register the class with `.addTool(ListMeetings.class)` on the builder of the beta `MessageCreateParams` class.